# How inference hooks checks a request

Inference hooks is Anthropic's inline data loss prevention (DLP) feature for Claude Enterprise, released in beta on August 5, 2026. Its design separates two jobs. A server chosen by the organization judges whether content may pass, and Claude carries out that judgment in real time, so that unapproved content is blocked before it reaches Claude.

The channel between the two is a signed WebSocket connection. Once an organization has turned the feature on, every inference request (that is, every request for the model to produce a response) is routed over that connection to a security server.

The first checkpoint comes ahead of generation. Claude passes the prompt to the organization's server together with its surrounding context. The server replies with a verdict, and a verdict takes one of two values: allow or deny. Claude moves forward only after a verdict has arrived.

Tool use brings a second checkpoint. When Claude calls a tool, that tool's response goes through the same check before it is handed back to the model. This holds for tools connected through MCP (the Model Context Protocol), through skills and through plugins.

Both checkpoints sit on the input side of the model. The prompt is examined before generation starts, and a tool's response is examined before the model reads it. In each case the block-or-allow call is made by the organization's DLP server.